The per-run concurrency limit for dynamic workflows in Claude Managed Agents (beta) is currently 64 working threads. A workflow run is a job the agent starts for work with many pieces, and each thread is a context-isolated event stream with its own conversation history. Once 64 threads are working at the same moment, the run creates no more until one of them finishes. The server sets this figure, your code can't change it, and the API doesn't promise that it stays at 64.